**Dollars or tokens: picking a budget for an agent**

Two questions lead to two different Claude Platform features. If the question is how much money one session may spend at most, the answer is a hard US dollar ceiling calculated at public list prices, known as a session budget. In Managed Agents that amount is written in cents, which makes "500" equal to $5. If the question is how Claude can pace itself across a whole agentic loop and wrap up in time, the answer is a token figure that Claude is told about, known as a task budget.